At a theme-park operator, the group behind the ride-queue app works in Claude Code as claude.ai users, and the company is a Claude Enterprise organization. A reporting analyst files a ticket requesting an Admin API key so she can chart the group's activity.

The ticket asks for the wrong key, because two separate APIs are involved:

- The Claude Code Analytics API is part of the Admin API and needs Admin API credentials, such as a Console Admin API key.
- The Claude Enterprise Analytics API uses an Analytics API key instead of an Admin API key.

For a Claude Enterprise organization, the Claude Code activity of claude.ai users is reported by the Claude Enterprise Analytics API. The analyst should therefore change her request to an Analytics API key and build her charts on that API.